Asked how many centimeters are in a meter, or what 7 times 8 is, `claude-opus-5-6` simply replies, because simple conversions, easy arithmetic and well-known math facts don't call for computation. A compound-growth calculation over hundreds of periods is different: it has many steps and depends on precision. Problems like that, along with ones involving large numbers, count as non-trivial math, and Claude solves them by running code when the Claude API request includes the code execution tool.